Getting from an empty Python environment to a working Claude request for chart analysis takes a short setup. A Claude Cookbook recipe published March 3, 2024 installs the `anthropic` package with `pip install anthropic`, imports the `Anthropic` class, and stores the model name in a constant so that every request reuses it:

```python
from anthropic import Anthropic

client = Anthropic()
MODEL_NAME = "claude-sonnet-5-5"

def get_completion(messages):
    response = client.messages.create(model=MODEL_NAME, max_tokens=8192, messages=messages)
    return "".join(block.text for block in response.content if block.type == "text")
```

Each question about a chart or slide deck then goes through this helper, which wraps the Messages API method `client.messages.create`.